**Q: I assumed that once Claude Tag is in our Slack alerts channel it can see our Datadog dashboards automatically. Is there anything else to set up?**

Being in the channel isn't enough. To watch monitors and alerts, Claude Tag requires the Slack channel to have a Monitoring connection. Examples are Datadog, Sentry and PagerDuty, and Claude uses that connection to read dashboards and alert state. Check that it's there before you paste any monitoring prompt by asking in the channel:

```text
@Claude what can you access from this channel?
```

If Monitoring isn't among the channel's connections, an admin can add it. After that, you can ask for scheduled dashboard checks or alert investigations.